A cold miss in Claude prompt caching is a request that finds no live entry for its prefix. It is the expected result when more than an hour separates the starts of Claude API requests sharing that prefix, since neither the 5-minute nor the 1-hour TTL (time-to-live) spans such a gap directly. The developer has two choices: accept the cold miss, or avoid it by re-warming the cache on a schedule, a technique known as cache pre-warming.